**Q: Does the Automations.app scheduling plugin cover Bluesky and Mastodon too, or just the big networks?**

It covers both. The Claude marketplace listing for Social Media & Scheduling - Automations.app names 12 platforms that the plugin creates posts for: Instagram, Facebook, LinkedIn, TikTok, YouTube, X (Twitter), Threads, Pinterest, Bluesky, Snapchat, Reddit, and Mastodon. Bluesky and Mastodon appear in that list alongside Instagram, Facebook and the rest. The listing ties these platforms to the plugin's main task, which is taking a website URL, an article, or a launch and turning it into two weeks of posts for those networks.